**Installing Claude in Chrome**

Claude in Chrome, Anthropic's browser extension, can be installed in two ways for use with Claude Desktop on third-party (3P). Users can install it themselves from the Chrome Web Store, in Google Chrome or Microsoft Edge on macOS or Windows. Alternatively, an admin can deploy the extension to users with Chrome's management policies. On 3P, the extension is available only to organizations managed from the Enterprise Admin Console.